The direct environment-variable federation path lets the Anthropic SDK run a Workload Identity Federation token exchange without any constructor arguments. It activates only when three things are set together: `ANTHROPIC_FEDERATION_RULE_ID`, `ANTHROPIC_ORGANIZATION_ID`, and either `ANTHROPIC_IDENTITY_TOKEN_FILE` or `ANTHROPIC_IDENTITY_TOKEN`. The organization ID is a UUID listed on the Organization page in the Claude Console settings. The SDK reads `ANTHROPIC_WORKSPACE_ID` too, but activation does not depend on it.

```bash
export ANTHROPIC_FEDERATION_RULE_ID="fdrl_..."
export ANTHROPIC_ORGANIZATION_ID="<organization UUID>"
export ANTHROPIC_IDENTITY_TOKEN_FILE="/var/run/secrets/anthropic.com/token"
```